Restricting what Claude's web fetch tool may open can be done by site or by where a link came from. By site, a Messages API tool definition takes either a permit list (`allowed_domains`, for instance `["example.com", "docs.example.com"]`) or a deny list (`blocked_domains`), never both together. By origin, links found solely in the results of client-side tools can be ruled out with `url_sources`. This definition pairs a deny list with that origin rule:

```json
{
  "type": "web_fetch_20250910",
  "name": "web_fetch",
  "blocked_domains": ["private.example.com"],
  "url_sources": { "client_tool_results": { "type": "none" } }
}
```